Ticket-to-code automation is one of the ways that engineers at Ramp, a financial operations platform, use Claude Code, Anthropic's AI coding assistant. They connect their project management systems directly to it. According to Anthropic's customer story on Ramp, Claude Code then pulls the ticket context, understands the requirements and implements solutions, with no manual information transfers along the way.